An agent that is in the middle of a task has its sandbox stopped if you apply a restored idle cleanup limit too early on a Docker Compose deployment of self-hosted Claude Managed Agents. After editing `CMA_SANDBOX_WORKSPACE_KEEP` in `.env` and copying any `/workspace` files you need from long-idle sessions, hold off until no session is running. At that point, switch to the running release's Compose directory and apply the change with this command:

```bash
docker compose up --build -d
```